The draft SSE deprecation announcement in the GitHub repository anthropics/claude-ai-mcp describes what happens to MCP (Model Context Protocol) servers that use SSE (Server-Sent Events) with Claude.ai. It says these servers will continue to work but may experience reduced functionality over time. Two examples are given: reduced session persistence and more frequent re-initialization. The announcement, titled "Streamable HTTP recommended for new MCP servers", has the status "Draft - needs comms review".